Chidi's shell script works in his terminal: it reads `budget.txt` from the current folder and calls a tool he installed under `/opt`. Once Claude Desktop on third-party (3P) runs it to print text above the message box, neither the file nor the tool is found.

The status line program, set with `sessionStatusLine` in version 4.4212.0 or later, doesn't get his terminal's folder or search path. Its working directory is `/`, or `System32` on Windows. Its `PATH` is `/usr/bin:/bin:/usr/sbin:/sbin`, or the System32, Windows, and Windows PowerShell folders on Windows. Tools outside those folders need to be called by their full path. Chidi writes out the tool's full path, and he changes the file reference as well:

```sh
#!/bin/sh
cat /opt/example/budget.txt
```